extract-contract-dates is a skill in the Propper plugin for Claude, a plugin that handles agreements for e-signature. It pulls every date, deadline and notice window out of an agreement and turns them into a dated list. Items on that list include the effective date, the term and expiry, and auto-renewal together with the notice deadline that precedes it.